**Q: New to quoting here. If a customer wants ten times the parts, every cost just goes up ten times, doesn't it? How does Claude for Manufacturing treat that?**

Not every cost does. According to the cost-buildup reference for the plugin's quote-build skill, cost lines behave differently across quantity breaks, which are the different quantities priced on a quote:

- Material scales roughly linearly.
- Labor scales with quantity but often improves with a learning curve.
- Setup does not scale at all. It is the same cost divided by more units.

Setup, the one-time cost of preparing a machine for the job, is why unit price drops sharply with volume, and the skill recomputes its per-unit share at each requested quantity.